Marguerite maintains the booking system for a touring theatre company and reaches it from Claude Code through an MCP server. When a colleague enters a date outside the season in the server's form, she wants the request called off. She is unsure whether calling it off is also the right way to keep the wrong date from the server.

Claude Code's `ElicitationResult` hook, which runs after a user answers an MCP server's request for input (an elicitation), offers two separate actions. This output, printed with exit code 0, makes the server receive `cancel`:

```json
{
  "hookSpecificOutput": {
    "hookEventName": "ElicitationResult",
    "action": "cancel"
  }
}
```

To withhold the values the user submitted, the hook should return `"decline"` instead, and the server then receives `decline` without them. Since Marguerite wants the date kept back, `"action": "decline"` is her choice.